Among the Anthropic verified plugins in the Claude plugin marketplace is one that turns a small set of photos into an album sheet. Its maker is MegaScenes, the same name as the account where the finished sheet is stored. The plugin is called Photo Album Builder, and its marketplace page on claude.com credits it with the line "Made by MegaScenes."